In a design review, a junior developer is told that her first version of an internal tool is built for far more traffic than anyone expects. She asks whether that criticism still holds when agents write much of the code. Sachin Malhotra, writing on September 14, 2026 about scaling Anthropic's test selection service, argues that over-engineering as a concept "is starting to slightly fade away, or at least the bar is moving much higher." He says teams can now start to account for 10-20x the perceived scale in their v0 designs, meaning the first version, as long as their budget allows for it. His reasoning is that quick scaling fixes bought a fraction of the time they did a year earlier, while completely redesigning a service also took a fraction of the time.